One permission policy as the default, with both web tools switched off individually, is a setup that a single Rust value can express for Claude Managed Agents (beta). With `auto` as that policy, the session's event loop must answer any call that pauses for approval. The value is a `BetaManagedAgentsAgentToolset20260401Params`, and the agent's create parameters receive it through `.add_tool(toolset)`.

```rust
let defaults = BetaManagedAgentsAgentToolsetDefaultConfigParams::new()
    .permission_policy(BetaManagedAgentsPermissionPolicy::auto());
let toolset = BetaManagedAgentsAgentToolset20260401Params::new()
    .default_config(defaults)
    .add_config(BetaManagedAgentsWebFetchToolConfigParams::new().enabled(false))
    .add_config(BetaManagedAgentsWebSearchToolConfigParams::new().enabled(false));
```